# Domain-based authentication in the MCP Registry

Publishers to the official MCP Registry (in preview) who authenticate with a domain name their server in the form `com.example.*/*`, where `com.example` is the domain in reverse-DNS order. Two domain-based methods exist, and they differ in where the proof is published. DNS authentication depends on a TXT record. HTTP authentication depends on a file served from the domain at `/.well-known/mcp-registry-auth`, so for `example.com` the address is `https://example.com/.well-known/mcp-registry-auth`.

The HTTP method proceeds in three stages with the `mcp-publisher` CLI. Working in the server project directory, the publisher first produces a file named `mcp-registry-auth` from a public/private key pair. Second, the publisher hosts it at the well-known path. Third, once it is hosted, the publisher runs `mcp-publisher login http`.

The choice of key is separate from the choice of method, because `login dns` and `login http` accept the same four options:

| Key location | Algorithm in the documented setup | How it is selected |
| - | - | - |
| Local file | Ed25519 | `--private-key` |
| Local file | ECDSA P-384 | `--algorithm ecdsap384` with `--private-key` |
| Google KMS | Ed25519 | subcommand `google-kms` |
| Azure Key Vault | ECDSA P-384 | subcommand `azure-key-vault` |

A command therefore names the method first and, for a cloud key, the key service second. As an illustration, a DNS login with a Google KMS key identifies the key by its full resource path, and it is run after the TXT record has propagated:

```bash
MY_DOMAIN="example.com"
MY_PROJECT="myproject"
MY_KEYRING="mykeyring"
MY_KEY_NAME="mykey"

mcp-publisher login dns google-kms --domain="${MY_DOMAIN}" --resource="projects/${MY_PROJECT}/locations/global/keyRings/${MY_KEYRING}/cryptoKeys/${MY_KEY_NAME}/cryptoKeyVersions/1"
```